**Q: Does the Claude Science agent reload my data at every step? And can it look at the plots it makes?**

It loads the data once, and it does see its plots. A Claude Science agent puts a dataset into a persistent Python or R kernel and explores it from there. Variables, dataframes and loaded models stay in memory across the whole analysis.

Every figure the agent generates is also fed back into its context, which lets it run QC on its own output. Anthropic's example is a UMAP: the agent spots the outlier cluster in the plot it just made and filters that cluster before moving on.